**A chat application decides which turns to save**

An application that appends each Claude reply to its message list needs one exception when it uses structured outputs. Occasionally the output fails to match the requested schema, and that reply should be neither stored in the history nor acted on by executing its tool calls. On models later than Claude 5.5, the Claude API can identify the reply to throw away: its `stop_reason` reads `"schema_enforcement_failed"`.